Anthropic's case study on DXC Technology describes the document problem in insurance. Submissions and claims come in by email, fax, paper and phone, and they need manual rekeying or optical character recognition (OCR). The industry holds four exabytes of data, and DXC's Bill Pieroni estimated that less than 15% of it is usable. Before Claude, making sense of these documents took at least 40 to 50% of expert time in claims operations.